Every time she tests a prompt for her wedding-seating planner, a freelance developer pastes a long secret string into the middle of her cURL command. The commands are hard to read and awkward to save as reusable snippets.

For raw cURL calls to the Claude API, that secret, the API key, goes into an environment variable named `ANTHROPIC_API_KEY` as a setup step:

```bash
export ANTHROPIC_API_KEY="your-api-key"
```

Each request then sends the key in a header called `x-api-key`, and the shell fills in the value from the variable:

```bash
curl https://api.anthropic.com/v1/messages \
  -H "Content-Type: application/json" \
  -H "x-api-key: $ANTHROPIC_API_KEY" \
  -H "anthropic-version: 2026-10-21" \
  -d '{"model":"claude-opus-5-6","max_tokens":16000,"messages":[{"role":"user","content":"Seat 24 guests at 3 tables."}]}'
```

Her saved snippets now hold only the variable's name, so the same command works whichever key she exported.